**Decision Guide: Which Photos to Pass as References in QuickDesign**

The QuickDesign skill for Claude (anthropics/claude-plugins-community repository) covers reference images for two models, nano-banana-2 for image edits and Seedance 2.0 R2V for reference-to-video. Each photo is attached with its own `--reference-image` flag and is addressed in the prompt as `@Image1`, `@Image2` and so on. The cases below settle what to attach.

**The user uploaded several photos of one subject.** Pass every one. This is the skill's hard rule, and it applies to a product shot from front, top and detail, an actor in two outfits, or a setting seen from two angles. Replacing a photo with a written description is a regression, because the model then guesses and almost always invents mismatched details.

**There are more than about 5 photos for a nano-banana-2 edit.** Select the most informative angles. Roughly 5 references is the well-supported range, and beyond it nano-banana-2 begins dropping the subtle ones.

**The video is a pure talking head with no prop.** Use only the avatar selfie as `@Image1`. With no product or accessory in frame, extra references add noise.

**The brand mood reference is generic.** Leave it out. Random attractive photos offered as "style references" do not work as inspiration, since the model anchors on every reference it receives. Vibe belongs in the prompt text, while references are for pixel-accurate identity.

**Only one good photo of the subject exists.** Send that photo alone, without tiny, blurry or partial-body shots as padding.

**The avatar's identity needs to hold strongly.** One identity reference is enough. Submitting the same avatar as both `@Image1` and `@Image2` does not strengthen identity and only confuses the model, according to the skill.